Team messages that need the owner's attention reach the report of Anthropic's business-pulse skill from a chat connector. With Slack connected, Claude is told to search owner-relevant channels for threads carrying @mentions or signs of urgency, and to collect messages aimed at the owner or tagged for follow-up as action items. A business on RingEx Chat gets the equivalent from the `read_team_chat` tool when that connector is present, although no call data exists there, only chat. In the Small Business plugin's skill, this material is called Internal Signals.